Noor is about to share a Claude Code mod with a community of translators. Every model call in it starts with the same long glossary, and she has to decide where the glossary goes so that prompt caching works for everyone.

`$.model.complete` offers two places: `prompt`, which becomes the user message, and `system`, which becomes the system prompt. Static content that the calls share belongs at the start of `prompt`, unless the author knows that requests go directly to the Claude API. When they do go directly, with an API key or a Claude subscription, either field works.

While Noor used the mod alone on her Claude subscription, keeping the glossary in `system` was fine. A mod that other people run should use `prompt`, because the author doesn't choose their provider. She moves the glossary to the first block of `prompt` and sets the cache breakpoint there.